`slack` being null on a Compliance API remote session does not show that the session served no Slack conversation. On `GET /v1/compliance/apps/sessions/remote` the object is null when `product_surface` (the product the session came from) is not `claude_tag`, for every session while the list is not narrowed to the products that it serves, and where no conversation is recorded. It is always null on the messages endpoint. The value can change or become null while the session exists, and that alone does not move `updated_at`.